# Fewer Model Calls: The Main Latency Term for Claude API Agents

An agent built on the Claude API works in a loop: the application sends a request, the model asks for tools, the application runs them, and another request carries the results back. Every request waits for its own time to first token (TTFT), the delay between sending a request and receiving the first piece of output. For a multi-turn agent, the number of calls is therefore often the largest term in the total wait. Agent-loop improvements either reduce the number of calls or make calls overlap. Four techniques reduce the number.

**Prefetching.** Some tasks always open with the same tool calls. When the opening calls are predictable, the application runs those tools itself before the first model call and places the results in the first user turn.

**Richer tools.** A tool that returns bigger pages, or accepts several IDs in one call, lets a heavy task finish in fewer calls. The gain has to be weighed against the extra input tokens and the faster growth of the context.

**Plain code.** Converting a format, looking up a value by key, and arithmetic that the application can do need no model call. Moving such a step into application code removes a call from the loop.

**Programmatic tool calling.** When a run of tool calls needs no reasoning between them, this feature lets Claude write one script that makes all of them. The model isn't sampled again until the script finishes. The feature carries a fixed overhead, so it gains little on a job of a few small calls, or on a job where each call depends on reading the previous result.

Changes of this kind alter what the model sees or writes, so each one is tested on an eval, the application's set of test tasks for checking quality.